"Where did it all go?" a high school music teacher asks when her spending comes out higher than she expected. She suspects one store and one expensive week. She also wants to see how her investments and digital coins look next to the money she has on hand.

Both questions fall within what the OnePay integration for Claude describes. Its Claude marketplace listing says that users can drill into transactions in three ways to understand their spending: by date, by merchant, or by category. The date view fits her expensive week, and the merchant view fits the store she suspects. The listing also says that users can monitor their investment portfolio and crypto holdings alongside their cash.

She adds the integration with "Add to Claude" at claude.com/marketplace/plugins/onepay, then asks Claude about her OnePay transactions at that merchant.